# Runbook: adding approval to an agent that already has live sessions

**Applies to:** Claude Managed Agents (beta), Claude API, Python SDK.

**Starting state.** The agent's `tools` array holds only this entry:

```python
{"type": "agent_toolset_20260401"}
```

The entry is valid, since `default_config` is optional. A permission policy decides which tool calls can run, and with none given the agent toolset falls to `always_allow`, so its calls execute unchecked. Amazon Bedrock treats the same entry differently: it gets `auto`, or `always_ask` where `auto` isn't available.

**Step 1. Find the field.** Policies are part of the agent's `tools` configuration (`Tools` in C# and Go), set at creation and changeable later by updating the agent. One policy for a whole toolset belongs in that entry's `default_config.permission_policy`. Java and PHP spell it `defaultConfig.permissionPolicy`; C# and Go spell it `DefaultConfig.PermissionPolicy`.

**Step 2. Write the target configuration.** An agent created this way holds every agent toolset call for your approval:

```python
agent = client.beta.agents.create(
    name="Coding Assistant",
    model="claude-opus-5-6",
    tools=[
        {
            "type": "agent_toolset_20260401",
            "default_config": {
                "permission_policy": {"type": "always_ask"},
            },
        },
    ],
)
```

For the existing agent, update it so that its toolset entry carries the same policy.

**Step 3. Handle the sessions that are running.** An agent update reaches only sessions created after it. Each running session holds on to the toolset configuration it was created with, so it still runs under `always_allow`. Update the tools of every such session to bring it under `always_ask`.